Preparing a lunchtime talk for colleagues at an accounting firm, Farah drafts a slide saying that an assistant like Claude is simply a model that has read a great deal of text. A coworker asks why, then, it follows instructions, and she has no answer.

The missing piece is training beyond pretraining. The evaluation output in the Claude Cookbook's retrieval augmented generation guide (July 2, 2024, from the Claude 3 period) explains the distinction. A pretrained model, initially trained on unlabeled text, is not inherently good at following instructions or answering questions. RLHF, short for reinforcement learning from human feedback, was used to create the helpful and safe Claude assistant. In that guide's recorded run, the judge, Claude 3.5 Sonnet, rejected an answer that mentioned only "finetuning and optimization" and missed both points. Farah's slide should state the base model's limitation and name RLHF.